An estate-sale website has an agent rewriting item descriptions, and the developer notices it is working through last month's sale, which is already over. Her instinct is to type "please stop" into the conversation and then delete everything.

The agent is a Claude Managed Agents session on Claude Models on Google Cloud (Anthropic managed), and stopping a running session there follows a fixed order:

1. Send the session a `user.interrupt` event. Don't send a `user.message` event after it, which rules out adding "please stop" as a follow-up.
2. Wait until the session's status is `idle`.
3. If the session is no longer needed, archive or delete it.

The third step is conditional, and it comes after the wait. Revoking Google Cloud access from the identity that created the session is no substitute for these steps, because access is checked at creation and a running session keeps running.